The `anthropic_skill` resource in the Anthropic Terraform provider responds to versions that were published without Terraform. If someone publishes a version of the Claude skill outside Terraform, the next apply publishes the files from the Terraform configuration again. A skill, in this provider, is a directory of files with a `SKILL.md` at its root.